**Sending GitHub workflow inference through your own cloud account**

An organization may want Claude's inference to run through a cloud account it already has. The default in the Claude Code GitHub Action is different: requests go straight to the Claude API, authenticated by an API key or OAuth token. Switching requires the provider's setup steps plus the matching input under `with:`.

For Amazon Bedrock:

```yaml
use_bedrock: "true"
```

For Google Cloud's Agent Platform:

```yaml
use_vertex: "true"
```

For Microsoft Foundry:

```yaml
use_foundry: "true"
```